Greg, a construction project manager, is willing to have an AI propose how his office divides work with a shared agent. He has two worries: that it will quietly assign itself the hard calls, and that it has the wrong idea of what the project is for.

The roster prompt in Claude Academy's course "Building Effective Human-Agent Teams" closes with instructions that cover both:

```
Keep every decision that needs judgment with a person and say which ones those are. Finish with the one-sentence north star you think this team is working toward, so I can correct it.
```

The first sentence leaves judgment calls with people and has the AI name them, so Greg can review the list. The second asks for a one-sentence statement of the team's goal. That sentence is only a proposal for Greg to fix, since humans always set the north star.